`inference_geo` selects where Claude's inference runs on the Claude API, but three platforms control region by other means and the parameter is not applicable there. Amazon Bedrock and Claude Models on Google Cloud (Google managed) determine the inference region from the endpoint URL or inference profile. Claude in Microsoft Foundry offers the US Data Zone Standard deployment type for deployments hosted on Azure, which keeps inference within the United States.